Prompting best practices, a guide in the Claude Platform docs, is where Anthropic points developers who want help writing prompts for Claude. The guide has general guidance on prompting, and it also has guidance specific to particular models. A developer starting a new feature on the Claude API can read it for both the broad advice and the advice tied to a given model.